With a PDF already encoded as a base64 string, a C# program can send it to the Claude API inside a user message. The message content becomes a list of two blocks, the document and then the question about it. The media type `"application/pdf"` and the type `"base64"` are filled in for the caller by the source class, `Base64PdfSource`.

```csharp
var message = new UserMessageParam {
    Content = new List<ContentBlockParam> {
        new DocumentBlockParam { Source = new Base64PdfSource { Data = base64String } },
        new TextBlockParam { Text = "List the main findings in this report" },
    },
};
```